# How to render a live reply from a Managed Agents session in Python

This recipe uses the Python SDK with Claude Managed Agents (beta, header `managed-agents-2026-04-01`). It assumes an existing `client` and `session`, with the SDK's `accumulate_managed_agents_event` helper and event types in scope.

**Open the stream with previews on.** Pass `event_deltas=["agent.message"]`. The opt-in applies to this connection only.

**Send the prompt inside the `with` block.** The stream is then already open when the `user.message` goes out.

**Fold events into snapshots.** An `event_start` begins from `None`. Each `event_delta` extends the snapshot stored under its `event_id`. Store the helper's result only when it isn't `None`.

**Let the buffered event win.** The complete `agent.message` pops its preview from the map and replaces it.

**Clean up and stop.** After `span.model_request_end`, no further deltas arrive, so leftover previews are cleared. The loop ends on `session.status_idle`.

```python
previews: dict[str, BetaManagedAgentsAgentMessageEvent] = {}

with client.beta.sessions.events.stream(
    session.id, event_deltas=["agent.message"]
) as stream:
    client.beta.sessions.events.send(
        session.id,
        events=[
            {
                "type": "user.message",
                "content": [{"type": "text", "text": "List the top-level folders."}],
            },
        ],
    )

    for event in stream:
        match event.type:
            case "event_start":
                snapshot = accumulate_managed_agents_event(None, event)
                if snapshot is not None:
                    previews[event.event.id] = snapshot
            case "event_delta":
                preview = accumulate_managed_agents_event(
                    previews.get(event.event_id), event
                )
                if preview is not None:
                    previews[event.event_id] = preview
                    print("".join(block.text for block in preview.content))
            case "agent.message":
                final = accumulate_managed_agents_event(
                    previews.pop(event.id, None), event
                )
                print("".join(block.text for block in final.content))
            case "span.model_request_end":
                previews.clear()
            case "session.status_idle":
                break
```

The three handlers read the identifier from different fields: `event.event.id` on the start, `event.event_id` on a delta and `event.id` on the buffered message. All three hold the same value.